Before agreeing to any cleanup, a finance operations lead wants to know how big the job is: how many ledger lines are being examined, and against how many wallets. The tres-rollup-rules skill in the TRES Finance plugin for Claude Code, which proposes rules that merge repetitive sub-transactions into daily or monthly entries, ends its inventory step with a count of what is in scope:

```graphql
query InScope($ts_Gte: DateTime, $ts_Lte: DateTime) {
  subTransaction(timestamp_Gte: $ts_Gte, timestamp_Lte: $ts_Lte) { totalCount }
}
```

The two timestamps bound the analysis window. When the lead wants all history analyzed, Claude omits the timestamp arguments entirely. Claude then reports the totals in this form: "Found X wallets, Y existing rules (Z active), N sub-transactions in scope."